A support-operations specialist reads a code diff and is puzzled by an extra sentence in the prompt of an agent that is supposed only to hand work off. The diff comes from the as-tool example run in anthropics/single-agent-loop-kit, made on 2026-10-09.

That run made only one change, and made it out of worklist order. Calling the `diagnostics` subagent as a tool came before any fold, such as the returns fold of the first example run, so the router was still a router. The router's prompt forbids answering the customer. The session therefore added one sentence so that the router could ask for a serial number. The README lists this among the things the run does not show, since it tested a single change on a system whose router role was still in place.